**Where do `max_uses` and `max_tokens` go for an advisor in Claude Managed Agents?**

*I'm porting an agent from the Messages API and can't find where to put my advisor limits.*

They have no place there: the advisor in Managed Agents offers neither a `max_uses` nor a `max_tokens` option. The advisor feature (beta), in which an executor model consults a higher-intelligence advisor model mid-generation, is also enabled differently in the two products. In the Messages API, you add a tool of type `advisor_20260301` to the request's `tools` array, and that tool definition is where `max_uses` (a cap on advisor calls) and `max_tokens` (a cap on advisor output per call) live. In Managed Agents, you set `advisor` in the agent's `multiagent` block instead.